The message `Invalid model parameter` from Claude in Microsoft Foundry is addressed in two places. In the request, set `model` to your deployment name; C# and Go call the field `Model`. In the Foundry portal, confirm that the deployment exists and is configured correctly. A Python request through an `AnthropicFoundry` client named `client`, for a deployment called `my-claude-deployment`, reads:

```python
message = client.messages.create(
    model="my-claude-deployment",
    max_tokens=1024,
    messages=[{"role": "user", "content": "Hello!"}],
)
```